**Does data from Anthropic's research interviews stay inside Anthropic?**

It may go outside the company. Study Participation Data, meaning the responses, study metadata, associated account data, and participation metadata collected from people in Anthropic research studies, surveys, or interviews, may be disclosed to the categories of recipients listed in the main Anthropic Privacy Policy. Look there under "How We Disclose Personal Data" / "Recipients". The Supplemental Anthropic Interviewer Privacy Policy also calls out one case in particular: Anthropic may share Study Participation Data with select third parties, with external researchers and journalists given as examples. The stated reasons for that sharing are to support open research and to inform public understanding of the issues researched.